**Forum thread: "My cleanup job loses files" (self-hosted Claude Managed Agents, Python SDK)**

> Our agent writes several charts. When the session goes idle, we download its files by name and delete the session. Sometimes charts are missing. Why?

**Accepted answer**

There are two likely causes. A session can be idle before the server has stored its outputs, and deleting the session removes them. Output names can also repeat, so saving by name may overwrite one chart with another. This version waits for the sync event (a preview feature) and saves by ID:

```python
betas = ["managed-agents-2026-04-01", "self-hosted-files-2026-12-09"]
event_types: list = ["user.tool_result", "session.files_synced"]

synced = False
for _ in range(60):
    events = client.beta.sessions.events.list(
        session_id, types=event_types, order="desc", limit=1, betas=betas
    )
    if events.data and events.data[0].type == "session.files_synced":
        synced = True
        break
    time.sleep(5)

for file in client.beta.files.list(scope_id=session_id, betas=betas):
    if file.downloadable:
        with client.beta.files.with_streaming_response.download(
            file.id, betas=betas
        ) as content:
            content.stream_to_file(file.id)
```

The first loop makes at most 60 checks, 5 seconds apart. You'll get the last tool result back until copying completes. Between the two loops, list `session.error` events with the same betas to see which outputs couldn't be stored.

> Why test `file.downloadable`?

The listing includes whatever you uploaded yourself, and uploads can't be downloaded.

> Can I delete the session when `synced` is `False`?

Not automatically. Reaching the time limit can mean that the server is still copying, so check that you have every file first.